# Review comments on a team wiki draft about Claude Code

A teammate on a Team plan drafted an onboarding entry. Each quoted line is followed by the reviewer's correction.

> "A cloud session edits the checkout on your laptop remotely."

That mixes up two features. A cloud session runs on cloud infrastructure, Anthropic-managed by default. Claude clones the GitHub repository you select into an isolated virtual machine, changes code there, and pushes a branch. The arrangement that runs on your laptop while you chat from elsewhere is a local session with Remote Control.

> "Remote Control has to be started from the terminal."

The terminal is one option. The VS Code extension, the Desktop app, and your phone or browser also work. You can then chat from claude.ai or the mobile app as well as where you started. A plain local session begins in the terminal, an IDE, or the Desktop app with **Local** selected, and the chat stays there.

> "Once a cloud task is submitted you have to wait, and changes need a new session."

Neither part holds. You can watch and steer while Claude works, or step away and return. After the branch is pushed, the same conversation lets you review the diff, leave inline comments, create a PR, or send another message to continue.

> "Connecting GitHub in the browser never involves your personal account."

Please remove this. During the browser connection, Claude can link GitHub accounts you own to our Claude organization if the Claude GitHub App is installed on them. On Team and Enterprise plans, Owners of the organization can see those linked accounts, a personal GitHub account included.